**Q: Letting an agent run shell commands for hours makes me nervous. What protections does the claude-quickstarts Autonomous Coding Agent Demo have?**

The README of Anthropic's Autonomous Coding Agent Demo describes a defense-in-depth security approach, meaning several protections layered together. The code for it is in `security.py` and `client.py`, and there are three layers.

The first is an OS-level sandbox, in which bash commands run in an isolated environment. The second is a set of filesystem restrictions that limit file operations to the project directory only. The third is a bash allowlist, a list of the specific commands that are permitted, such as `ls`, `npm` and `git`. When the agent tries a command that is not in the allowlist, the security hook blocks it.